**Session endpoints in Anthropic's beta API**

The session endpoints in Anthropic's beta API reference live under `/anthropic/v1/sessions`. Create Session and List Sessions act on the collection. Get Session, Update Session and Delete Session share the path of one session and differ by HTTP method. Archive Session is a `POST` to that session's `/archive` path.

```
POST   /anthropic/v1/sessions                       Create Session
GET    /anthropic/v1/sessions                       List Sessions
GET    /anthropic/v1/sessions/{session_id}          Get Session
POST   /anthropic/v1/sessions/{session_id}          Update Session
DELETE /anthropic/v1/sessions/{session_id}          Delete Session
POST   /anthropic/v1/sessions/{session_id}/archive  Archive Session
```